Take a Claude Managed Agents vault holding three credentials, and archive it. With the beta webhooks, four events are emitted: one `vault.archived` plus three `vault_credential.archived`, one for each credential. Deletion cascades the same way, giving `vault.deleted` and a `vault_credential.deleted` for every underlying credential. Earlier in the lifecycle, making the vault emits `vault.created`, and each credential added emits `vault_credential.created`.